**What is the basic success case I should test before launching auto-connect on my Claude connector?**

Auto-connect is Claude's name for Enterprise Managed Auth, available on Claude Team and Enterprise plans. In this flow, Claude presents your authorization server with a signed JWT called an identity assertion, and your server returns an access token. The first pre-launch check is the positive one: an assertion from an issuer that a customer workspace has registered must sign in the right user, not just some user. Run the check twice, once with `resource` present and once with it absent, since both variations have to work. After those two runs pass, move on to the cases that your authorization server has to refuse, such as unregistered issuers and replayed assertions.